**Q: Why did Rocket Money build Rowan, and who is it meant for?**

Aaron Dignan, Rocket Money's VP of Product & AI, explained the bet in a Q&A with Anthropic. In his view, technology over time brings to everyone what used to be exclusive to the 1%; taking an Uber or a Waymo, he said, is doing what was reserved for a celebrity 20 years ago. The most successful people have a finance expert looking after things and advising them, and Rowan, the company's text-message financial assistant built on Claude, is meant to put that kind of expert in everyone's pocket. Dignan said the audience is the large number of people who want to manage money well but lack the time, aptitude, or interest to sit in an app.